How a drug works, how well it performs in specific numbers, its safety in incidence rates, who can't use it or where it falls short, and when physicians reach for it: these five points describe a marketed rival in a competitive map. They fit into a single paragraph of 3-6 sentences, with mechanism held to one sentence. This is the content requirement for marketed Level 1 and Level 2 competitors in the asset-comps synthesis phase, found in the `anthropics/life-sciences` GitHub repository.